Mei operates a shared service for several tenants. She wants each agent's calls stamped with the right tenant and any key the agent supplied dropped, even when the agent spells the header with underscores.

An `allow` verdict in `srt-proxy`, the HTTP proxy of Anthropic Sandbox Runtime, does both. The decider, the process that approves requests, lists the edits, and the proxy forwards the request after removing `removeHeaders` and setting `setHeaders`.

```json
{"t":"verdict","id":7,"action":"allow",
 "setHeaders":{"x-tenant":["a"]},"removeHeaders":["x-api-key"]}
```

Names match case-insensitively, with `-`, `_` and `.` as one character, so every spelling the client sent is removed.

An allow may not set or remove a framing header: `host`, `content-length`, `transfer-encoding`, `connection`, `upgrade`, `te`, `trailer`, `keep-alive` or `proxy-connection`. It may set a credential header only through the `cred` and `credential` fields.